Helen, who owns a Claude for government organization at a regional planning commission, glances at the funding graphic in the admin portal and sees a barely filled bar. She tells her team that nearly all of the money is still available, then notices the remaining dollar figure is much smaller than she assumed.

On the **Billing** page, the length of the bar under the billing account's balance shows only what was used. Credit that expired unspent doesn't lengthen it, so a short bar can sit beside a reduced balance. The **Used and expired** line gives both amounts, for example "$20,000.00 used (5%) · $280,000.00 expired". The bar's color follows the spend alerts, the warnings raised as the balance runs low and when it runs out. Helen should read length for use and color for alert status.